The file `partner-built/zoom-plugin/skills/zoom-apps-sdk/examples/layers-camera.md` in Anthropic's knowledge-work-plugins GitHub repository is an example guide titled "Layers API - Camera Mode". It belongs to the zoom-apps-sdk skill of the Zoom plugin, a Claude plugin for planning, building and debugging Zoom integrations. The guide covers the camera mode of the Zoom Apps SDK Layers API, which overlays graphics on the user's own camera feed, and it names three things to build with it: virtual camera effects, branded frames and interactive overlays.